A DevOps engineer named Oskar updated Claude Code and found that his startup script quit with an error. The script had worked for months and included a flag he believed confined the commands those sessions ran:

```bash
claude remote-control --sandbox
```

Claude Code 2.1.300 (October 14, 2026) removed the `--sandbox` and `--no-sandbox` flags from `claude remote-control`. Neither flag had any effect, so Oskar's sessions had not been sandboxed by that flag. Since that release, passing either one makes the command exit with an error.

The fix has two parts. He drops the flag from the script:

```bash
claude remote-control
```

Then, because he does want sandboxing, he sets `sandbox.enabled` in his Claude Code settings, which is the way to sandbox these sessions.